# Decision guide: which measure of expectations to use before earnings

The `earnings-preview` skill in Anthropic's anthropics/financial-services repository names four ways to gauge expectations before a company reports. Each answers a different question.

**What is the published estimate?** Use consensus. The skill warns that consensus estimates change, so their source and date should always be noted.

**What does the buy-side expect?** Look for "whisper numbers", the figures that come from buy-side surveys. The skill says that they are often more relevant than published consensus.

**How has this stock behaved on past reports?** Historical earnings reactions help calibrate expectations. The suggested search is "[company] earnings reaction history".

**What does the market expect?** The options-implied move shows this, and the skill says to compare it with your own scenarios.

These measures feed two later parts of the preview.

The first is scenario analysis. The skill tells Claude to build three scenarios, bull, base and bear, in a table with columns for revenue, EPS (earnings per share), key driver and stock reaction. Each scenario must say what would need to happen operationally, what management commentary would signal it, and how the stock has moved on similar prints, meaning similar earnings reports. History supplies that last answer.

The second is the catalyst checklist, which identifies the 3-5 things that will determine the stock's reaction. Its first template item sets a metric against either consensus or the whisper number and explains why it matters. The other two template items are a guidance item that the buy-side expects to hear and a narrative shift, such as strategic changes, M&A or restructuring.